**Picking a model for an agent that needs mid-session system context: is it only the Opus line?** *A colleague told me the smaller models can't take it.*

Your colleague is mistaken. In Claude Managed Agents (beta), `system.message` events, which append system-level context for the current turn and later ones, work on these models:

- Claude Fable 5, Claude Fable 5.1 and Claude Fable 5.2
- Claude Mythos 5, Claude Mythos 5.1 and Claude Mythos 5.2
- Claude Opus 4.8 and later
- Claude Sonnet 5.5 and later
- Claude Haiku 5.5

Claude Sonnet 5 is not supported, so a Sonnet-based agent needs Claude Sonnet 5.5 or newer. Only the agent's primary model is checked, so that is the one to compare with the list.